# Border Conventions in the dcf-model Skill

The dcf-model skill, part of the model-builder plugin in Anthropic's financial-services GitHub repository, gives Claude instructions for building discounted cash flow (DCF) valuation models in Excel. One of its presentation rules is that borders are mandatory. The skill's stated reason is that models without professional borders are not client-ready.

Three line weights are used, and each marks a different level of structure. Thick borders of 1.5pt surround the major sections: Key Inputs, Projection Assumptions, 5-Year Cash Flow Projection, Terminal Value, Valuation Summary, and each individual Sensitivity Analysis table. Medium borders of 1pt separate sub-sections, dividing Company Details from Historical Performance, and dividing Growth Assumptions, EBIT Margin and FCF Parameters from one another. Thin borders of 0.5pt go around data tables, of which the skill names two kinds: the scenario assumption tables (Bear | Base | Bull | Selected) and the matrix of historical versus projected financials.

At the smallest level the rule reverses. Individual cells inside a table receive no borders at all, which keeps tables clean and scannable.

These borders are applied to a worksheet whose detailed layout the skill also prescribes. The DCF sheet is described in six numbered sections:

1. Header
2. Market Data
3. DCF Scenario Assumptions
4. Historical & Projected Financials
5. Free Cash Flow Build
6. Discounting & Valuation

The list of thick-bordered areas and the list of six layout sections use different names. Terminal Value and Valuation Summary, for example, each get their own 1.5pt outline, while both appear inside Discounting & Valuation in the sheet layout.